Whether local data from an earlier setup comes over on its own in Claude Desktop on 3P (Claude Desktop on a third-party provider) depends on how the organization is managed. Without the Enterprise Admin Console, two conditions must both hold: there is a configured organization ID, and an admin has set `automatic3pImport`. Console organizations get the behavior by default. There it appears at Capabilities > Claude.ai data import > Automatically import earlier third-party sessions.